**Decision Guide: Matching Client Information to a Claude for Financial Advisors Partner**

An advisory firm considering Claude for Financial Advisors, Anthropic's offering for advisory teams, can begin by asking what kind of client information it wants Claude to use. The matches below rest on what partners say on Anthropic's product page.

**If the question is about a household or a financial plan,** look at Tamarac and MoneyGuide. A partner quoted by Anthropic says that bringing Claude together with these two products means an advisor can understand certain elements of a household or a plan "in the time it takes to ask." The claim covers certain elements only.

**If the need is insight into sophisticated investment portfolios,** consider Addepar. It reports that investment professionals rely on its data and intelligence foundation to manage nearly $10 trillion in assets. Its collaboration with Anthropic, it says, gives clients access to its portfolio intelligence in Claude wherever they work.

**If the firm has built its client relationships on Salesforce,** Salesforce says a connection to Claude lets those relationships travel with the advisor, within the permissions and controls the firm already has.

**If personal context is what is missing,** Zocks addresses it. Mark Gilbert, CEO and Co-founder of Zocks, said the expanded collaboration between Claude and Zocks brings together data and personal client context that used to be fragmented across sources and systems. In his account, this grounds tasks and analysis in a more complete understanding of the client and gives enterprise firms greater flexibility to build AI workflows around how their advisors work.